Who may create projects, who may view them, and who may triage findings are three questions that admins can settle for their organization. The means of doing so is a set of role-based access controls, which Anthropic described as new on October 21, 2026, when it announced the continuous-scanning beta of Claude Security in the Claude changelog.